**Matching two words when their order is unknown**

One tool's description might mention a database before it mentions a query, while another's reverses them. The pattern `"database.*query|query.*database"` catches both, since each side of the `|` covers one order. Similarly, `"get_.*_data"` leaves the middle open and so reaches `get_weather_data` as well as `get_user_data`, and the bare word `"weather"` reaches tools whose name or description includes it. These are patterns that Claude 4.5 and later models commonly send to the regex variant of the Claude API's tool search tool, `tool_search_tool_regex_20251119`.